**Q: I've wired up plenty of OAuth integrations and always register my own client. I figured I'd do the same for a Claude custom connector. Anything special?**

Check the server's documentation first. Choose "Your own OAuth client" for a custom connector only if the remote MCP (Model Context Protocol) server's documentation says it requires a client you register yourself. Otherwise, the OAuth sign-in method offers "Claude's OAuth client (CIMD)" and "Automatic registration (DCR)."

If the server does require your own client, enter the client ID, and add the client secret if the server issued one. Then register this address as the redirect URL for that client:

```
https://claude.ai/api/mcp/auth_callback
```